**Q: My shop is in the UK. I assume tax-season-organizer can still run its numbers and just call the result a rough generic estimate?**

No, the skill forbids exactly that. Tax-season-organizer, in Anthropic's Small Business plugin, tells Claude never to run a US calculation on a non-US business and never to relabel one as a generic estimate. Claude instead says in one line that the paths are US-specific, stops the US math, and offers `/close-month` for the periods in scope. The skill's sample wording for a UK business is: "The quarterly-estimate and 1099 paths here are built for US federal tax. Your books are in the UK, so I'll get your closed-books packet ready for your accountant instead of a US estimate."